Twice now, Priya has tagged a release of her MCP server and noticed afterward that `server.json` still carried the previous version number. Her workaround is a sticky note on the monitor. The GitHub Actions workflow for the MCP Registry (in preview) has an optional step that replaces the note by copying the version from the Git tag into `server.json`.

```yaml
- name: Set version in server.json
  run: |
    VERSION=${GITHUB_REF#refs/tags/v}
    jq --arg v "$VERSION" '.version = $v' server.json > server.tmp && mv server.tmp server.json

- name: Publish server to MCP Registry
  run: ./mcp-publisher publish
```

The first line strips `refs/tags/v` from `GITHUB_REF`, so the tag `v1.0.0` yields `1.0.0`. Then `jq` writes that value to the `version` field in a temporary file, which replaces `server.json`. The step belongs ahead of `./mcp-publisher publish`. In the example workflows it is commented out, so Priya has to uncomment it.